**Q: To change a Zoom Contact Center queue's operating hours I'd request `contact_center:update:queue_operating_hours:admin`, yes?**

No. That endpoint is listed with a `patch` action instead of `update`. The granular OAuth scopes reference in the Zoom plugin for Claude (repository `anthropics/knowledge-work-plugins`) gives these two scopes for a queue's operating hours:

```
contact_center:read:queue_operating_hours:admin    # get
contact_center:patch:queue_operating_hours:admin   # update
```

The guess is understandable, because neighboring endpoints in the Queues table do use `update`. Updating the queue itself needs `contact_center:update:queue:admin`, and updating a queue agent needs `contact_center:update:queue_agent:admin`. "Update a queue's operating hours" is the only entry in that table with `patch`.